Several tool calls in a Claude Managed Agents session can need answers at once, so the TypeScript reference loop (beta sessions API) handles them concurrently, with a separate task for every pair of step (confirm or run) and call. If another client approves a call while the local prompt is open, that prompt's task is cancelled. Errors from cancelled tasks are ignored, but any other task error ends the program with `process.exit(1)`. Cancellation, including the final cleanup shown here, works through each task's own `AbortController`.

```typescript
const tasks = new Map<string, AbortController>();
// After the loop ends
for (const task of tasks.values()) task.abort();
```